SuperLawyer users were surveyed about time and cost, and Anthropic's case study on Law&Company reports the results. Of users of the Claude-powered South Korean legal assistant, 92.5% saved time, with 46.8% saving over 30 minutes per hour of work. In the same survey, 70% reported cost savings, with 30% noting a "meaningful reduction in costs."